**Q: Everything under `From claude.ai:` gets added with `--claudeai`, right? One entry shows a source next to it and I'm not sure what that's for.**

Not everything does. In Claude Code, the `From claude.ai:` section printed by `claude plugin marketplace list` can include git-based marketplaces shared through claude.ai, and each of those appears with a source. Add such an entry using that source and the ordinary add command, leaving the flag off. If the printed source were `your-org/plugins`, you would run:

```bash
claude plugin marketplace add your-org/plugins
```

In a session, `/plugin marketplace add` takes the same source. The `--claudeai` flag is for the marketplaces you add by name, such as `claudeai-organization-library`.